Three weeks into due diligence on a packaging company, an investment associate has two piles of material to get through. One is what specialists have already said about packaging and neighboring industries. The other is what he heard on research calls he held himself. Switching between places to read them keeps breaking his concentration.

The GLG plugin in the Claude marketplace addresses both piles. Its listing says users can search thousands of expert transcripts, explore insights across industries, and review content from their own research calls, all without leaving their workflow. For the associate, transcript search covers what experts have said about packaging, cross-industry exploration covers the neighboring sectors, and call review covers his own conversations. The listing presents all three activities as happening directly in Claude once he adds the plugin from claude.com/marketplace/plugins/glg.